`granular-scopes.md` is a reference file in the Zoom plugin, a Claude plugin for planning, building and debugging Zoom integrations. Its full path is `partner-built/zoom-plugin/skills/oauth/references/granular-scopes.md` in the GitHub repository anthropics/knowledge-work-plugins. Titled "Granular OAuth Scopes", the file is a set of two-column tables that map Zoom API endpoints to granular scopes. A line at the top credits Zoom's own documentation page as the origin of the content:

```
https://developers.zoom.us/docs/integrations/oauth-scopes-granular/
```